While drafting an agent that summarizes customer tickets, a support lead named Rafael types `color: orange` in the frontmatter and leaves the model line out, assuming it is optional.

Both choices break the format in the create-cowork-plugin component schemas from Anthropic's anthropics/knowledge-work-plugins repository. An agent is a plugin component defined in a Markdown file at `agents/agent-name.md`, and in its YAML frontmatter both `model` and `color` are required string fields with fixed sets of values. `model` takes `inherit`, `sonnet`, `opus` or `haiku`. `color` takes `blue`, `cyan`, `green`, `yellow`, `magenta` or `red`. Orange is not on the list.

Rafael replaces his lines with values from those sets:

```markdown
model: inherit
color: cyan
```

The sample `code-reviewer` agent in the same schemas uses `model: inherit` and `color: blue`.